Ruth has a single slide on which to show her finance committee how Anthropic's workplace products have developed. She needs years, names and a short phrase for each step.

Anthropic's Claude Cowork deployment guide, "Deploying Claude across your organization," summarizes the evolution of AI at work in three stages. The first is Claude in 2023, under the phrase "Collaborate with Claude": ask questions, get answers. The second is Claude Code in 2025, under "Build with Claude": accelerate development cycles and ship faster. The third is Claude Cowork in 2026, under "Delegate to Claude," which connects to a user's desktop and files for end-to-end task completion.

Ruth can build the slide as three rows, each holding a year, a product and what it enables. The verbs collaborate, build and delegate give her committee a short way to remember the order.